Copying generated inputs out of a long reply by hand has become Ingrid's least favorite task. She is a data analyst testing a report-summarizing prompt, and each reply mixes Claude's reasoning with the values she needs.

The Claude Cookbook recipe "Generate synthetic test data for your prompt template" parses the reply in Python. Its Claude API prompt asks for a plan first, then a `<variables>` block with one tagged value per template variable (a `{{NAME}}` placeholder). With the reply in `result` and the names in `variables`:

```python
import re

extracted_variables = {}
for var in variables:
    var_match = re.search(f"<{var}>(.*?)</{var}>", result[result.index("<variables>") :], re.DOTALL)
    if var_match:
        extracted_variables[var] = var_match.group(1).strip()
```

The slice restricts the search to the part of the response from the `<variables>` tag onward. Each matched value is stripped of surrounding whitespace, and Ingrid ends up with a dictionary from variable name to generated value.